**Which resource creates an environment in the Anthropic Terraform provider, and what is the minimum I must set?**

Use `anthropic_beta_environment`. It is the unified Environment resource of the Anthropic Terraform provider and covers both cloud and self-hosted environments. Only one argument is required: `name`, a human-readable string.

```terraform
resource "anthropic_beta_environment" "example_beta_environment" {
  name = "python-data-analysis"
}
```

Six arguments are optional: `betas`, `config`, `deletion_protection`, `description`, `metadata` and `scope`. Of these, `config` holds the environment configuration, `description` is a string that describes the environment, and `metadata` is a map of user-provided string key-value pairs. The provider is in public beta, so breaking changes may require updates to a configuration.